**Could you rank the Claude models by price for me? And does paying more buy a bigger window?**

From most to least expensive, base input / output prices per million tokens are:

1. Claude Fable 5.2: $8 / $40
2. Claude Opus 4.8 (legacy): $5 / $25
3. Claude Opus 5.6: $4 / $20
4. Claude Sonnet 5.6: $2 / $10
5. Claude Haiku 5.5: from $0.10 / $0.50

Paying more doesn't add room. All five have a 1M-token context window and a maximum output of 128K tokens on the synchronous Messages API. The Claude Haiku 5.5 figures are "from" prices, meaning a starting point. Claude Opus 5.6, the current Opus model, is cheaper than the legacy Claude Opus 4.8 on both input and output.